**If I start Claude Code at the repo root, it only gets the root skills, right? I assumed the per-package ones stay out.**

That holds only until Claude starts working in subdirectories. A Claude Code session launched at the repository root has the root skills in scope, and it also picks up the skills of each subdirectory Claude touches as the session goes on. In a large codebase those can add up to hundreds.

This matters because Claude selects a skill by reading the names and descriptions of everything discovered so far. Starting from a subdirectory such as `packages/api/` gives a different scope: that directory's skills, those of its parents up to the root, and the user and enterprise levels.